Claude Cowork is used to draft the appeal, the campaign's message asking for support, in Claude Academy's year-end campaign example for nonprofits. Claude writes it in the organization's own voice. The appeal features a parent's story, and Claude does the drafting only after checking that this parent agreed to share the story.